**How to wire events and build a test screen for the Zoom Video SDK on React Native**

These instructions follow the event handling example in the partner-built Zoom plugin for Claude, which is part of Anthropic's knowledge-work-plugins GitHub repository.

**Part 1: wire the events**

1. Register your listeners, the code that runs when the SDK reports an event, a single time. Put the registration near the app root or the session root.
2. Take the payload, the data delivered with each event, and map it to a typed state update.
3. Retain cleanup code so that listeners are removed when the component unmounts or the user leaves the session.

**Part 2: build one session screen**

To get a production-like test surface, the plugin's example recommends implementing a single custom session screen. Add five things to it:

1. Actions for joining and leaving.
2. Local controls, namely mute-unmute and video on-off.
3. Device controls, namely a camera switch and a speaker toggle.
4. Video tiles that show the remote participants.
5. A panel that logs events with timestamps.

**Part 3: use the screen to validate**

Join a session from the screen, operate the local and device controls, and then leave, checking the event log panel as you go. The reason for keeping everything on one screen, in the example's words, is that "This minimal UI gives fast validation of core media and event paths without relying on sample navigation complexity."